Products missing photos, descriptions or SEO, items priced at zero, incorrect old prices and discounts, and sold-out goods still on display are catalog problems that a Horoshop (Хорошоп) seller may want found without any edits being made. A read-only audit of this kind is the job of check-catalog, a skill in Store Manager for Horoshop by MakeBox, a plugin listed in the Claude marketplace.